**My very first Zoom API call this morning came back 429, and my app hadn't sent anything yet. Also, the limits I see don't match the docs. What's going on?**

Both symptoms appear in the rate-limiting guide of the partner-built Zoom plugin in Anthropic's knowledge-work-plugins repository. A 429 on the day's first request means another app on the same Zoom account has already used the quota. Zoom rate limits apply per account, and every app on that account draws from the same allowance, so your app can be blocked without having sent a thing. For limits that differ from the documented numbers, the guide says to check your account type, because Free, Pro and Business+ accounts have different limits.